**Someone on my team switched off the Compliance API for a while. Did we lose the records of Anthropic viewing our data? What about everything else?**

You kept the first and lost the second. Those records are Access Transparency events, which appear as `anthropic_access` events in the Claude Platform Compliance API Activity Feed. Anthropic continues to record them while the Compliance API is off. Reading them requires the Compliance API to be on, so they become available again once you re-enable it. Your organization's other activity is handled differently: it isn't recorded during the time the Compliance API is off, and there's no way to recover it afterward.